**Q: I pulled a sample of conversations from our Claude support chatbot. What exactly do I look for when reviewing them?**

Two checks show whether the chatbot understands and answers customers.

For query comprehension accuracy, ask whether Claude interpreted the inquiry correctly. Look at its reading of the customer's intent, the critical next steps and what a successful resolution would look like. Aim for 95 percent or higher.

For response relevance, rate how well each reply addresses the customer's specific question or issue. The target is a score of 90 percent or above. To do this at scale, use LLM-based grading, in which a language model rates the responses.